**Post-incident review: a slow export tool and the wrong kind of "async"**

*Background.* A Python service calls `claude-opus-5-6` through the tool runner, the beta helper in Anthropic's SDKs that executes tools and manages the request cycle automatically. One tool builds a large export and is slow. The team wanted Claude to carry on with other parts of the request while the export ran.

*First attempt.* An engineer moved to the async client, swapped `@beta_tool` for `@beta_async_tool`, and declared the function with `async def`. Claude's turn still paused until the export finished. An async function is a property of the application's own code. Async tools are a separate Messages API feature, the one that lets Claude keep working during a slow tool call, and declaring a function async does not switch that feature on.

*Second attempt.* The team considered having the function return early with a result signalling that the job was in progress. A tool function executed by the runner cannot return that kind of result.

*Third attempt.* The team tried the async tools feature while keeping the runner. A call to the feature's wait tool came back as `Error: Tool 'wait' not found`. That text is the runner's error for a tool it doesn't know, and it is how the runner answers a wait call.

*Root cause.* All three attempts met the same limit: the tool runner doesn't support async tools, and under it Claude waits for every tool's result.

*Action.* The export path was rewritten as a hand-written loop against the Messages API, which is what async tools require. Endpoints that have no need for Claude to work during a tool call kept the tool runner.